**Which plan covers Claude working in a browser?**

A freelance translator watched a colleague's Claude move through web pages and wants the same help. He has no paid subscription yet, and he wonders whether he needs the top tier or one particular model.

What he saw was Claude in Chrome, the browser extension that lets Claude read, click, and navigate websites. It is available on paid plans: Pro, Max, Ultra, Team, and Enterprise. Any of the five qualifies, so a Pro subscription is enough. He can use it in the Chrome side panel, in Claude Cowork, and in Claude Code.

Model choice doesn't restrict him, because Claude in Chrome is available on all public Claude models. Since the extension acts on websites for him and remains risky despite safety classifiers, he should review "Use Claude in Chrome safely" before starting.